**Timeline: How Deepgram moved its engineering onto Claude**

Deepgram is a North American software startup whose speech models let software hear and talk. Anthropic's customer case study describes the stages through which the company rebuilt its engineering on Claude.

1. **Pressure on the old workflows.** Deepgram's engineering surface spans inference, APIs, SDKs, billing, integrations, infrastructure and apps, and traditional workflows could not cover it fast enough. Kris Efland, VP of Engineering, said that competitors and startups the company had not yet heard of were building AI-native while the cost of code generation was approaching zero. "If we don't ship it, someone else does, and customers follow whoever ships," he said.
2. **Unofficial adoption.** Meanwhile, Claude use was outrunning any official plan. Engineers moved from personal API keys to Claude Max subscriptions that they paid for out of pocket.
3. **The decision.** Deepgram concluded that it had to rebuild as an agentic company or be out-shipped. It calls this effort DG2.
4. **The bake-off.** DG2 started with data: a real-world comparison of Claude Code against other coding agents. Four things mattered most: raw model quality on Deepgram's Rust, Python and infrastructure-as-code codebases, fit with existing internal tools, the ability to verify its own work, and zero-friction access for every engineer.
5. **Mid-2026 cutover.** Access was formalized through a hard cutover of the entire company to Claude Enterprise, with SSO (single sign-on) and organization-scoped allowlists for the Model Context Protocol (MCP), over which Claude Code connects to other systems. Retention and tool permissions are centrally managed too, and new-hire accounts are issued automatically before day one.